**Q: Can a Claude Enterprise spend limit reset weekly or daily? I see a `period` field, so I guessed there were options.**

Today the only value is `"monthly"`. In the Claude Enterprise Admin API, `period` is the recurring window over which a spend limit (a cap on a member's usage credit spending) is enforced and after which spend resets.

Your code shouldn't assume that it will always be `"monthly"`, though. The field is an open string, and additional period values may be added in the future. When a client meets a value it doesn't recognize, it should treat it as opaque and fall through rather than fail. The API is in public beta and available to organizations on Enterprise plans with usage credits enabled.